The head of a small research team spends her mornings turning short requests into scripts and figures, and she is curious how far another firm had managed to hand such work to software. She wants a first-hand statement of what it did and at what level.

Aaron Linsky, CTO - AI/ML at Bridgewater Associates, gave one in September 2023. He said: "Claude is the highly capable model behind our upcoming Investment Analyst Assistant on Amazon Bedrock, which is able to take basic instructions, generate Python code, work through errors, and output charts and tables much like a first or second-year analyst would". The sequence runs from a simple instruction through code and error handling to finished charts and tables. His benchmark was a junior one, in line with the assistant's purpose of supporting junior members of Bridgewater's team, and he described the tool as upcoming.